Never assume that the plugin blocking your chosen name in a Claude Enterprise marketplace is yours. Another person might have created it, or a previous try of your own might have, in which case the first step is to find out whether that upload was stored. Add a version to the ID in `details.plugin_id` only when it is the plugin you intended to update. If it is not, or no such ID is given, pick a different manifest `name`. The Plugins API signals this situation on `POST /v1/organizations/plugins` with `409` `plugin_name_taken`.